Scheduling nurses across a month of shifts involves rest rules, leave requests and skill coverage that all interact. A rostering product sends these puzzles to Claude through the Claude API. The team wants Claude to work through the constraints before proposing a roster, and ward managers would like a glimpse of how it got there.

Thinking fits both goals. It lets Claude reason through a problem ahead of its answer, and the developer chooses how much of that reasoning to see. The request's `thinking` field configures it, and responses carry `thinking` blocks beside the answer. One pattern streams a summary of the thinking as it arrives and shows the roster afterward.

If the product adds tools, adaptive thinking reasons before the first call when the request calls for it, so a `thinking` block may be absent. Extended thinking, the other type that reasons before a call, is deprecated.